Five steps take an app through a readiness check that precedes real-time media. The app first initializes, then handles permissions and devices, then runs targeted diagnostics, follows with comprehensive diagnostics, and finishes with tear-down and cleanup. This sequence is the lifecycle workflow of the Zoom Probe SDK as described in the probe-sdk skill, part of the partner-built Zoom plugin in the anthropics/knowledge-work-plugins GitHub repository.